An executive assistant supports two financial advisors and is preparing for Thursday's meeting with a prospective client. She has to know which files to expect: something for the conference room screen, something to hand over, and something to send afterward.

Step 4 of the investment-proposal skill, in the meeting-prep-agent plugin of Anthropic's anthropics/financial-services repository, specifies three outputs that match those needs. The first is a PowerPoint presentation of 12-15 slides with firm branding. The second is a PDF leave-behind version, which the prospect keeps after the meeting. The third is a one-page summary for the follow-up email. She can plan around that set by loading the deck, printing the PDF and holding the summary for the email. The skill also says that compliance must review the proposal before it is presented to prospects.